The xlsx-author skill in the Earnings Reviewer plugin, listed in the Claude marketplace, produces a .xlsx file on disk instead of driving a live Excel workbook. The listing calls this approach headless, meaning the file is written without operating an open spreadsheet application. The skill is intended for managed-agent sessions with no open Office app.